**The step between building and using a Claude XML agent**

Once the `agent` object exists, the Claude Cookbook's LangChain RAG tutorial of March 14, 2024 (Python, langchain 0.1.11) performs one more setup step before asking a question. The agent and the original `tools` list are handed together to an executor, with the `verbose` argument turned on. That executor is an instance of the `AgentExecutor` class from `langchain.agents`, stored as `agent_executor`:

```python
from langchain.agents import AgentExecutor

agent_executor = AgentExecutor(agent=agent, tools=tools, verbose=True)
```